Ingrid is the only IT person at a marketing agency and has no time to repackage Claude for every release. She would rather let the app keep itself current, provided her device management console (MDM) continues to list it as installed afterward.

Claude Desktop for Windows can manage its own versions alongside an MDM. Ingrid leaves the `disableAutoUpdates` policy unset, so the app goes on checking for updates about every four hours and applying them. She deploys the MSIX once, through a Win32-wrapped `Add-AppxProvisionedPackage` install. Then she writes a custom detection script built on this command:

```powershell
Get-AppxPackage -Name Claude
```

The script checks for a version greater than or equal to the one she provisioned. That comparison keeps the MDM reporting Installed after the app self-updates to a newer build.